# Risk register: async tools in a procurement agent

The agent below runs on the Claude API with async tools: a slow custom tool call is acknowledged with a running result, and its output is delivered later as a late result. The model supports async tools and the wait tool is in `tools`. One tool collects supplier quotes through a paid service, and another places orders.

**Risk 1: quote text is taken at face value.**
Each late result repeats the job ID, which can help Claude match output to a call. The repeated ID gives the content no extra credibility. *Control:* treat late results as untrusted tool output.

**Risk 2: an order is placed without consent.**
When Claude ends its turn with the quote job still running, the application resumes the conversation with a `user` message containing the late results, often with nothing else in it (the exception is when Claude's response was empty). Claude may answer by ending its turn again or by calling tools, including the order tool. The message has the `user` role, yet no person approved anything. *Control:* never count it as approval, and enforce the approval in application code.

**Risk 3: the paid job runs twice.**
In rare cases Claude ignores the late result and calls the same tool again. *Control:* make the repeat harmless by handing back the job already in progress or the result stored from it, without restarting the work.

**Risk 4: the application waits forever.**
After `end_turn`, the loop waits for running calls to produce results, and a stuck job may never do so. *Control:* define an application-level limit on this wait, longer than the slowest tool's duration, and end the calls when it is exceeded.